**How much text is supposed to appear in artwork made with the canvas-design skill?**

Very little. The canvas-design skill in Anthropic's anthropics/skills repository has Claude first write a design philosophy (an aesthetic movement) and then express it in artifacts that are 90% visual design and 10% essential text. The philosophy itself must emphasize four things: visual expression, spatial communication, artistic interpretation and minimal words. It is meant to guide the later visual step to express ideas visually and not through text, following the skill's principle that "Information lives in design, not paragraphs."